# Code review: a cleanup script for telemetry destination lists on Claude Platform on AWS

The script under review removes archived workspaces from the workspace lists of telemetry destinations, the targets that receive workspaces' spans. It runs this request once per workspace:

```bash
curl https://aws-external-anthropic.$AWS_REGION.api.aws/v1/organizations/telemetry_destinations/$DESTINATION_ID/workspaces/$WORKSPACE_ID \
    -X DELETE \
    -H 'anthropic-version: 2026-10-21' \
    --aws-sigv4 "aws:amz:$AWS_REGION:aws-external-anthropic" \
    --user "$AWS_ACCESS_KEY_ID:$AWS_SECRET_ACCESS_KEY" \
    -H "x-amz-security-token: $AWS_SESSION_TOKEN" \
    -H "anthropic-workspace-id: $ANTHROPIC_AWS_WORKSPACE_ID"
```

**Request shape: approved.** This is the Claude Platform on AWS form of the Remove a Telemetry Destination Workspace call. The regional host is right, `--aws-sigv4` signs with `aws:amz:$AWS_REGION:aws-external-anthropic`, `--user` supplies the access key pair, and the session token travels in `x-amz-security-token`.

**Two workspace variables: add a comment.** The workspace being removed is `$WORKSPACE_ID` in the path. The `anthropic-workspace-id` header takes a separate variable, `$ANTHROPIC_AWS_WORKSPACE_ID`. A short note would keep a later editor from merging them.

**Archived targets: approved.** The endpoint can remove an archived workspace from a list, so the script's purpose is supported.

**Handling of 404: change requested.** The script currently aborts on any failure. A 404 is what the API returns when the workspace isn't on the destination's list. For a cleanup job, logging that case and moving to the next workspace fits better than stopping.

**Handling of 400: change requested.** The loop visits every destination, including those whose `workspaces.type` is `all`. Such a destination doesn't have a list, and the API rejects the removal with 400. Skip those destinations before sending any request.